**Holding the Zoom Cobrowse start button until the SDK is ready**

In the full customer page from the Cobrowse SDK get-started guide of the partner-built Zoom plugin for Claude, nobody can click start before initialization finishes. The button begins disabled with the label "Loading..." and becomes "Start Support Session" only after `ZoomCobrowseSDK.init` reports success. Its click handler wraps the JWT fetch and the start call in try/catch, and reaches the session through a variable saved during init, named `sessionRef`.

```html
<button id="cobrowse-btn" disabled>Loading...</button>
```

```javascript
try {
  // fetch the JWT from your server, then:
  sessionRef.start({ sdkToken: token });
} catch (error) {
  console.error("Failed to start session:", error);
}
```